A developer at an online ticket shop is rewriting the checkout. His rule is simple: no ticket is issued until payment is confirmed. What he cannot easily check by hand is whether some unusual order of events, such as a retry arriving at the wrong moment, gets around that rule.

The Verity by Codacy plugin in the Claude marketplace addresses this kind of code. According to its listing, on logic where the order of events matters, such as payments and authentication, Verity applies formal verification, which searches for the sequence that breaks the user's rule. The listing also sets a condition on what stops the work: "only a bug it reproduces on the real code blocks." For the checkout, a suspected bad sequence would block only once Verity had reproduced it against the developer's actual code.